**Choosing the organization when listing roles**

A request for roles in the Claude Compliance API names its organization in the URL itself, by the organization's UUID written as a string. With that UUID held in a shell variable, the address looks like this:

```
https://api.anthropic.com/v1/compliance/organizations/$ORG_UUID/roles
```

The segment filled by `$ORG_UUID` is the path parameter `org_uuid`. List Compliance Roles has no path parameter besides this one.